**How an LLM judge grades RAG answers**

Retrieval augmented generation (RAG) lets Claude answer questions from a knowledge base. The Claude Cookbook guide "Retrieval augmented generation" (published July 2, 2024) measures end-to-end accuracy with an LLM judge, a second model that compares each Generated Answer from the pipeline with a reference called the Correct Answer. In the recorded run, Claude 3 Haiku generated the answers and Claude 3.5 Sonnet judged them. Each verdict came back as XML:

```xml
<content>
<explanation>The Generated Answer is correct...</explanation>
<is_correct>true</is_correct>
</content>
```

The `<explanation>` holds the judge's reasoning, and `<is_correct>` is either true or false.

Claude 3.5 Sonnet graded on substance rather than wording. It accepted small terminology differences, minor omitted details, and additional material that did not contradict the reference. One question concerned PDFs, and its reference said that Claude can summarize uploaded PDF documents so that long documents are easier to digest without reading everything. The generated answer added remarks about text analysis and the Claude Cookbooks. The judge treated those remarks as supplementary and returned true.

Leaving out a critical element produced the opposite verdict, even when the rest was reasonable. Another question asked when to use chain of thought (CoT) prompting, in which Claude reasons step by step before answering. The reference named two deciding factors: whether the task needs the in-depth thinking that a human would have to work through, and the latency implications of CoT. The generated answer discussed performance and latency, essentially making the same point twice, and never asked whether the task's complexity warranted CoT. With one of two key factors missing, the judge returned false.